# Code Review Checklist: Conventions for an MCP Server on TypeScript SDK v2

A reviewer can check a server against these conventions from `skills/mcp-builder/reference/node_mcp_server_v2.md`, the mcp-builder skill's Node/TypeScript guide in the anthropics/skills repository.

**Compiler settings**

- `target` is `ES2022` and `lib` is `["ES2022"]` in `tsconfig.json`.
- Both `module` and `moduleResolution` are `Node16`.
- Sources come from `rootDir` `./src`, output goes to `outDir` `./dist`, and `include` is `["src/**/*"]`.
- Six flags are on: `strict`, `esModuleInterop`, `skipLibCheck`, `forceConsistentCasingInFileNames`, `declaration` and `sourceMap`.

**Tool definitions**

- Names are snake_case, describe an action and carry a service prefix, in the manner of `github_create_issue`, `asana_list_tasks` or `slack_send_message`.
- Each tool has a `title` for display, a `description` and `annotations`, along with an `inputSchema` when it accepts arguments.
- The `inputSchema` is a Zod object schema. `z.object({...})` is acceptable, and `z.strictObject({...})` is the form that refuses unknown arguments. Handlers need no argument type annotation, because the SDK infers the types from the schema.

**Leftover Zod 3 calls**

SDK v2 uses Zod 4, which replaced some of the older APIs. Search the code for the forms in the left column.

| Zod 3 form | Zod 4 replacement |
|---|---|
| `.strict()` | `z.strictObject({...})` |
| `z.nativeEnum` | `z.enum(MyTsEnum)` |
| `z.string().email()` and similar | `z.email()`, `z.url()`, `z.uuid()` |

In the table, `MyTsEnum` stands for a TypeScript enum of the project's own, passed directly to `z.enum`.